**Dated API version sent by the `anthropic` Python SDK: does it differ between 1.x and 2.x?**

Yes. Each of those major lines of the `anthropic` Python SDK sends its own Claude API version:

| SDK line | API version sent |
|---|---|
| 1.x | `2023-06-01` |
| 2.x | `2026-10-21` |

The package version and the API version are two separate identifiers. Upgrading a project from 0.x to 1.x leaves you on an SDK that sends `2023-06-01`. Going to 2.x, which sends `2026-10-21`, is a separate migration. If you want to stay on the line that sends `2023-06-01`, use the requirement specifier `>=1,<2` for the `anthropic` package.